A tech lead reviews a pull request for a feature that was requested as "let users join the Zoom meeting inside our app." The code creates a meeting through an HTTP call and shows the user a link to click, and she senses that it solves a different problem.

The wrong-path detector in the Zoom plugin's Meeting SDK runbook, in Anthropic's knowledge-work-plugins repository, gives two signs that separate SDK work from REST work. An implementation that produces `join_url` links instead of SDK join calls is on the REST path. Code that depends on `GET/POST /v2/meetings` is on the wrong path when the user asked for an embedded in-app join experience.

Because the request here was for an in-app join, the pull request should move to the Zoom Meeting SDK, with a signature endpoint and a frontend join through `ZoomMtg` or `ZoomMtgEmbedded`.